Suppose a Claude API telemetry destination, an OTLP/HTTP target for OpenTelemetry spans, has five headers and one needs a new value. The four untouched values are each counted as 4,096 bytes, since their true lengths aren't readable, and together they use up the 16,384-byte limit. The remedy, whenever four or more other headers exist, is to resend their values along with the changed one. This counting applies when the `headers` map of a beta Update a Telemetry Destination request sets a value, and the limits from create still hold.